# Decision guide: when to set `multi_file_format=zip` on an Artifact download

The Claude Compliance API returns an Artifact's content from `GET /v1/compliance/apps/code/artifacts/{artifact_id}/content`, the Download Code Artifact Content endpoint. Its lone query parameter, `multi_file_format`, is an optional string, so the choice is binary: send `zip`, the one value it supports, or omit the parameter. The Artifact's kind decides which is right.

| Artifact | Is `multi_file_format=zip` required? | Result with the parameter set |
|---|---|---|
| Claude Doc (`artifact_type` is `claude_docs`) | Yes | A ZIP archive with one Word file for each text tab |
| Claude Sheet (`artifact_type` is `claude_sheets`) | Yes | A ZIP archive containing a single .xlsx file |
| Any other Artifact whose latest version has several files | Needed to receive the version as an archive | A ZIP archive of those files plus an index, `files.json` |
| Any other Artifact | No | The latest version can still arrive as a single file |

Claude Docs and Claude Sheets have no other download form. Leaving the parameter off for either one produces a `422` with `multi_file_unavailable`. Neither of their archives includes a `files.json`.

For every other kind of Artifact, the parameter does not guarantee an archive. A ZIP of the latest version's files comes back when that version has more than one file, and otherwise the response may be a plain single file. The way to tell is the file name in the `Content-Disposition` header. It is `{artifact_id}.zip` for a ZIP archive and `{artifact_id}.txt` for anything else, whatever the content is, so test whether the name ends in `.zip` before you try to unpack the body.